**Structure of the audit justification document**

The audit justification document generated by the Prior Authorization Review skill in anthropics/healthcare opens with a required disclaimer header and then has eight numbered sections:

1. Executive Summary
2. Medical Necessity Assessment
3. Criterion-by-Criterion Evaluation
4. Validation Checks
5. Decision Rationale
6. Documentation Gaps, included if any exist, each listed with criticality level and impact on the assessment
7. Audit Trail
8. Regulatory Compliance

Claude writes the report to `outputs/audit_justification.md`.